**I've led a few legacy migrations, and behavior drift is always the worry. My understanding is that the Code Modernization plugin claims to verify that the new code matches the old once I sign off on its plan. Right?**

Yes, that is the claim its listing makes. Once you approve the plan, Code Modernization, a plugin in the Claude marketplace on claude.com, carries out one of three kinds of work: an upgrade, a rewrite or a rebuild. According to the plugin's listing, this comes with "independent proof that the new code behaves like the old." The plan you approve is produced earlier, after you start the plugin with `/modernize`.